**Q: Silly question maybe, but if my question is already written on the picture, like a labeled diagram, do I have to type it again for Claude?**

You can let the image carry it. This is called visual prompting: the prompt is placed inside the image itself. In the Claude Cookbook notebook "Best practices for using vision with Claude" (May 8, 2024), whose Python code calls `claude-opus-5-5`, an image of a circle with a question written on it was sent as a user message holding only the image block, with no text block. Claude answered the written question, applying πr^2 to the stated radius of 12 and giving 144π square units. The image does need to contain a question, because a version without one got only a description back.